**Checking in TypeScript that a plugin actually loaded**

After listing a Claude Code plugin in the `plugins` option, a developer can confirm it is available by looking for an entry such as `{ name: "my-plugin", path: "/absolute/path/to/my-plugin" }`. The TypeScript Claude Agent SDK reports it in `message.plugins`, next to `message.skills` and `message.slash_commands`, on the system initialization message.

```typescript
import { query } from "@anthropic-ai/claude-agent-sdk";

for await (const message of query({
  prompt: "Hello",
  options: {
    plugins: [{ type: "local", path: "./my-plugin" }]
  }
})) {
  if (message.type === "system" && message.subtype === "init") {
    console.log("Plugins:", message.plugins);
    console.log("Skills:", message.skills);
    console.log("Commands:", message.slash_commands);
  }
}
```